A "start over" button in a running-coach app is meant to wipe the current chat. Testers report two oddities: the button sometimes fails mid-answer, and a fresh chat still has the notes that the agent saved earlier.

Both match how deletion works in self-hosted Claude Managed Agents, where you run the server and database. Deleting a session through the API removes the session and its history from your database, though the server keeps the session's ID. The server can refuse the delete while the session is running, so the app should handle a refusal and retry later.

The delete doesn't reach copies elsewhere: database backups, exported logs and traces, and what the agent wrote to a memory store all remain. On Kubernetes, the session's `/workspace` volume can also stay afterward. The developer clears any of these separately.